**Agent identity and its planned extensions in Claude Tag**

Claude Tag places Claude in shared Slack channels where many people work with it at once. Its access model rests on agent identity: Claude acts under its own accounts, which an admin provisions and ties to a workspace or channel, so that no single person's credentials are in play. Anthropic calls agent identity the foundation of Claude Tag's access model.

In its article on agent identity, Anthropic named two security features that it planned to add on top of this foundation. Both were presented as future plans.

The first is just-in-time credential grants. With these, a user could approve one sensitive action in the moment, and the agent's scope would not be permanently widened as a result.

The second is an identity-aware overlay, aimed at organizations with more complex clearance structures. Under the model as the article describes it, a channel member without direct access to a repository can ask Claude to read it if the channel's profile grants Claude that permission. The planned overlay would place user-level checks on top of the agent's scope. Claude would then act only when two conditions both hold: the channel's profile allows the action, and the permissions of the person making the request allow it too.